**I'm choosing between Claude Managed Agents and the Messages API for a long-running task. Both let me set `thinking.display` to `"updates"`, right?**

No, only the Messages API does. An agent in Claude Managed Agents has no `thinking` field at all, so it has nowhere to hold a display setting. If you build on Managed Agents, track what the agent is doing through session events.

On the Messages API, `thinking.display: "updates"` reveals progress updates, the short notes that supported models such as Claude Opus 5.5 write between tool calls about what they found and what comes next. That setting is in beta, and each request needs the `thinking-display-updates-2026-08-18` beta. Your progress UI therefore depends on the product: thinking blocks with text on the Messages API, or session events on Managed Agents.